A screenwriting app sends an entire TV series' scripts to Claude Sonnet 4.5 to check continuity. In May 2026, the large requests begin returning errors, though short ones still work and the code still sends `context-1m-2025-08-07`.

That header enabled the 1M token context window beta, and the beta had a retirement date of April 30, 2026 for Claude Sonnet 4.5 and Claude Sonnet 4. Anthropic announced the date on March 30, 2026. Past it, the header has no effect on these two models. They keep the standard 200k-token context window, and any request that exceeds it returns an error, which explains why only the big script bundles fail. The fix is to migrate to Claude Sonnet 4.6 or Claude Opus 4.6. Both support the full 1M token context window at standard pricing, and neither needs a beta header for it.